A fifth-grade teacher has a fractions lesson she likes, but her class is spread out. Some students are still shaky on earlier skills, most are on track, and a few finish in minutes. She wants to keep the lesson and make it reach all of them.

The `k12-lesson-differentiation` skill is built for this job. It adapts an existing K-12 lesson for students at three proficiency levels: below, at and above grade level. It covers four subjects, which are math, ELA (English language arts), science and social studies.

The skill is one of four agent skills included with Claude for Teachers, and its source code is in Anthropic's GitHub repository anthropics/k12-teacher-skills. The other three are `k12-lesson-plan-creation`, `k12-lesson-prep` and `k12-check-for-understanding`. The teacher brings or names her fractions lesson, and the skill works from that lesson.